Connector sign-up pages, meaning the screens that your site displays while someone signs up with Claude (beta) as they add your connector, might open in a small browser window. They might also open in the browser on a phone. Check your login page, any sign-up steps and your permission screen at that size to confirm that each one works.